**I opened Claude in last week's deck and my old chat popped back up. Then I opened a duplicate of the file and it acted differently. What's going on?**

Both behaviors are intended in Claude for PowerPoint. Opening the Claude pane in a presentation where you've used it before reopens your most recent conversation in that presentation, with a notice saying so. Select New chat if you want a fresh one.

A copy is handled differently. There the pane offers that conversation instead of reopening it, and you select Continue to bring it back. You get the same offer when the presentation is under another name or in another folder.